Four answer choices with a single correct one, preceded by a fact pattern and a call of the question: that is the structure Claude is to use for multiple-choice practice aimed at the traditional UBE. The bar-prep-questions skill, which Anthropic publishes in the law-student plugin of its claude-for-legal GitHub repository, calls this the classic MBE (Multistate Bar Examination) format.